A developer on a parcel-locker startup wants to point terminal Claude calls at a different address for an afternoon of debugging. She adds `--base-url` to her `ant` command, and requests keep going where they went before.

Her `ant` CLI (1.43.0 or later) is set up for Claude Models on Google Cloud (Anthropic managed), the Anthropic-operated Claude API reached with Google credentials. In that setup neither `--base-url` nor `ANTHROPIC_BASE_URL` is used. The URL override is `--google-cloud-base-url`, or the variable `ANTHROPIC_GOOGLE_CLOUD_BASE_URL`.

The override comes with a warning: whichever address it names receives her Google token. A value left in the shell after debugging keeps sending the token there, so she clears it when she is done:

```bash
unset ANTHROPIC_GOOGLE_CLOUD_BASE_URL
```